Anthropic's On-Call Kit (anthropics/oncall-kit) sorts all of its content into four kinds. Skills live in `skills/` and are changed by humans through pull requests, with Claude proposing. Policy lives in `ONCALL.md` and is changed by humans only, also by pull request. Routines are scheduled instructions that live in the Slack channel, and anyone in the channel changes them by saying so there. Memory consists of `lessons.md` and `paging-log.md`, which Claude appends to directly and humans prune, plus Anthropic-side channel memory.